**New to Claude Cowork. What do I have to do before my first task?**

Three things, in this order:

1. Open Claude.
2. Run the guided setup.
3. Point Cowork at where the work lives.

Once those three setup steps are finished, you can brief Claude on a task, step away, and come back to review the results. The third step tells Cowork where your material is. For an audit of visual assets, for example, you point Claude at your assets folder and your brand guidelines. Claude Academy walks through the setup in "Get started in Claude Cowork in three steps."